**Who raises a Claude Tag spend limit, and where**

Claude has stopped answering in a sales operations channel, saying "You've reached a Claude Tag spend limit." Owen messages the person who runs the company's Slack workspace, who searches Slack and finds nothing to change.

Owen has probably asked the wrong person. Claude Tag brings Claude into Slack, but its spend limits are raised on claude.ai, at `claude.ai/admin-settings/usage/claude-tag`. The admin who does this is whoever manages the organization's Claude account at claude.ai, and that isn't necessarily the Slack administrator. If Owen doesn't know who it is, he can ask whoever set Claude up in the workspace.

The cap he hit may be set for the whole organization or for this channel alone, as the message is identical for both. Once the admin has raised it, Owen mentions Claude in the same thread to retry.